**Printing only the text from a Claude stream (TypeScript)**

*New to this! I'm looping over `client.messages.stream()` in the Claude API TypeScript SDK and I get a pile of event objects. Which ones hold the actual words?*

The words are in text deltas, which are small increments of the reply. Finding them takes two checks: `event.type` must be `"content_block_delta"`, and `event.delta.type` must be `"text_delta"`. When both hold, the new text is in `event.delta.text`.

```typescript
const stream = client.messages.stream({
  model: "claude-opus-5-6",
  max_tokens: 64000,
  messages: [{ role: "user", content: "Write a story" }],
});

for await (const event of stream) {
  if (
    event.type === "content_block_delta" &&
    event.delta.type === "text_delta"
  ) {
    process.stdout.write(event.delta.text);
  }
}
```

The second check matters because `content_block_delta` events can carry other delta types too, such as `thinking_delta`. Writing each piece with `process.stdout.write` shows the reply as it arrives.